**Q: Diagnosis codes are only part of my day. Is anything planned around procedures, drugs or auditing to go with the ICD-10-CM Coding Skill?**

The ICD-10-CM Coding Skill's README points to three additions to the Claude for Healthcare plugin. Two are further code-system skills, one area being procedure coding and the other drug/supply coding. The third is a coding-audit workflow. The README says that these slot in alongside the ICD-10-CM skill "as they're built," which describes future work rather than features the skill already has.

The ICD-10-CM skill itself, found at `skills/icd10-cm` in the anthropics/healthcare GitHub repository, extracts billable diagnosis codes from clinical notes the way a professional coder builds a claim.